How does work actually get from a lead agent to a subagent in a Claude Managed Agents multiagent session (beta)? The developer declares a roster of agents in `multiagent`, and the platform equips the coordinator's thread, its own conversation stream, with tools to work that roster. One lets it see who is available; another lets it assign a task to a member or send that member a message. Their names are `list_agents` and `send_to_agent`, respectively.